# Error catalogue: 400 responses when changing async tools on a deployment

A scheduled deployment in Claude Managed Agents (beta on the Claude API, header `managed-agents-2026-04-01`) starts agent sessions on a cron schedule. Its `async_tools` field, spelled `asyncTools` in Java and PHP and `AsyncTools` in C# and Go, decides whether those sessions run with async tools. It can be set on create or update, and enabling it can add runtime and token costs to every run.

**1. The request sends `null`.** The field takes `{"type": "enabled"}` or `{"type": "disabled"}`, and `null` is rejected with a 400 error. The mistake is easy to make by analogy with `budget`, the optional per-run spending cap, where `"budget": null` is the valid way to remove the cap (Python `budget=None`, TypeScript `budget: null`, Ruby `budget: nil`, CLI `--budget null`, Rust `.budget(Nullable::Null)`). A deployment can even receive a budget again after removal, unlike a session. To switch async tools off, send the explicit value:

```python
client.beta.deployments.update(
    deployment.id,
    async_tools={"type": "disabled"},
)
```

**2. Async tools are turned on for an agent with an unsupported model.** Enabling them prompts the API to check the agent's models. If one model lacks support, the request gets a 400 error.

**3. The agent is changed while async tools are on.** The same model check runs here, so a request that never mentions `async_tools` can still be refused when the new agent uses a model without support.

**Not an error: the update succeeds and a running session is unchanged.** Sessions copy `async_tools` when they start, so the new value applies from the next run. Budget updates work the same way, and the cap of a session already in progress is changed through that session.